Since 2026-08-17, Anthropic has signed Access Transparency log checkpoints (signed commitments to the log's entries; the log is in beta) with an ECDSA key. To confirm a locally held copy, a verifier checks that the SHA-256 of its DER `SubjectPublicKeyInfo` equals `1dff5fe420d49743fe444a04fc17f818eea856699dec2ebbc24df15602c74a58`. The first 4 bytes of that fingerprint give the short selector. This is the `ecdsa_p256_sha256` key with key hash `1dff5fe4`, published with the status "Current signing key".